**Q: My handler regex-cleans Claude's prose before sending it to mobile clients, and it breaks often. Is there a platform feature meant for this?**

Yes: structured outputs. You send a JSON schema (a description of the fields and types you expect) together with the request, and Claude's response follows that schema. This is the feature to pick on Claude Platform when the answer must have the format of an API response, with a fixed shape that your clients can rely on.

In the Anthropic Python SDK, you can describe the body as a Pydantic model, pass it to `client.messages.parse` as `output_format`, and read `response.parsed_output`. Structured outputs have stable status on the Claude API and work with models such as `claude-opus-5-6`.